**The /status command in Claude Code**

`/status` is a command run inside Claude Code that shows which authentication method is currently active. Its output lets a user verify whether an API key from the `ANTHROPIC_API_KEY` environment variable is in use rather than a Claude subscription.

```
/status
```

Running it periodically is a recommended practice, since an environment variable key takes priority over a subscription and is billed at API pay-as-you-go rates.